**Q: Subagents, hooks, output styles, slash commands... they blur together for me. Which job does each one do in the Cookbook's AI Chief of Staff?**

In that Claude Cookbook agent, built with the Python Claude Agent SDK, each feature has its own role:

- **Subagents** handle specialized work. Financial analysis goes to the `financial-analyst` subagent, which has its own instructions, tools and context.
- **Hooks** maintain audit trails and compliance guardrails. One logs report writes and edits to `chief_of_staff_agent/audit/report_history.json`. To load hooks, `setting_sources` must include both `"project"` and `"local"`.
- **Output styles** adapt communication to stakeholders, as the `executive` style does in the final demo.
- **Slash commands** give users convenient shortcuts. `/budget-impact` expands to a full prompt defined in `chief_of_staff_agent/.claude/commands`.

The final demo, which analyzes hiring 3 senior engineers, combines all four.